**Q: Just added Adspirer Search Ads to Claude. How do I hook up my ad accounts, and how do I check later that they're still connected?**

The Adspirer Search Ads plugin has a command for each job. To connect, run:

```
/setup
```

This links Google Ads and Microsoft Advertising to Adspirer, lets you choose which accounts to work on, and gives you a first look at what is running. For the later check, run:

```
/status
```

That command shows which Google Ads and Microsoft Advertising accounts are connected and active on Adspirer Search Ads. It also reports how much of your plan's usage is left.